**Which Claude models can run on Priority Tier**

Service tiers are the classes of capacity that the Claude API assigns to requests. Standard is the default, best-effort class. Priority Tier places requests ahead of all other traffic. The feature is legacy, and it is offered on select models only. Through the Messages API on the Claude API, seven models are covered.

Four of the seven belong to the Opus family:

- Claude Opus 4.8
- Claude Opus 4.7
- Claude Opus 4.6
- Claude Opus 4.5

The remaining three come from other families:

- Claude Fable 5
- Claude Sonnet 4.6
- Claude Haiku 4.5

A place on this list is only the first requirement. The organization sending the request must also hold a Priority Tier commitment, which is a contract for prioritized token capacity. Anthropic has ended sales of these commitments. A team that adopts Claude Sonnet 4.6 today without a commitment therefore gets no priority handling, even though the model is supported. Organizations that bought earlier can keep using Priority Tier through their contract end date, and anyone who needs guaranteed capacity should contact sales at https://claude.com/contact-sales.

The third requirement is a match between the contract and the model. Each commitment is tied to one specific model version. A contract that names Claude Opus 4.6 is capacity for Claude Opus 4.6, and it does not act as a pool for every Claude model or for the other three Opus versions.

Checking eligibility thus takes three questions. Is the model one of the seven? Does the organization hold a commitment that is still running? Does that commitment name this model version?